The shopping and merchant agents in anthropics/commerce-agents can run on Managed Agents, and the repository includes a deployment script for it, `scripts/deploy_managed_agent.sh`. Resolving the Managed Agents manifest is handled by a module that this script runs. The module is part of `commerce_common`, the package both agent roles build on, and its file name is `manifest.py`.